**`sandbox.enabled: true` and the Claude Code 2.1.78 security fix**

`sandbox.enabled: true` is the setting that turns on the Claude Code sandbox. A security issue affected it: when the setting was present but dependencies were missing, the sandbox was disabled silently. Claude Code 2.1.78 (March 17, 2026) fixed this by showing a visible startup warning in that situation. Version 2.1.83 (March 25, 2026) later added `sandbox.failIfUnavailable`, which exits with an error instead of running unsandboxed.